ando-build-mini-app, one of the skills included in the Ando plugin on the Claude marketplace, builds or refines an Ando miniapp for a team workflow. Examples given for such a miniapp are triage, structured input, and a shared interactive view. The skill is meant for designing a miniapp, validating it, and publishing it to the audience it is intended for.